**Parallel prompt testing and office tasks**

Survey analysis, data processing and similar office work, along with testing prompts in parallel across evaluation suites, were the two areas where sequential chained prompts were the weaker choice. The tool favored for both was Claude for Sheets. That comparison comes from a graded answer in Anthropic's Claude Cookbook guide on retrieval augmented generation (RAG), dated July 2, 2024, and it describes the Claude documentation as it read at that point.